**Why can't dependency ordering solve this? I want `anthropic_workspace` created first, then a Claude agent inside it, all in a single apply.**

Ordering between resources doesn't help, because the workspace is fixed earlier than that. The Anthropic Terraform provider (beta) signs in before it plans, and the credential it signs in with decides which workspace it acts in. A workspace that the same run is about to create can't be the one that credential points at.

So one `terraform apply` cannot both create a workspace and manage Claude Managed Agents resources in it. Write two configurations: the first creates the workspace, and the second holds the agents, environments and other Managed Agents resources, run with a credential for the new workspace.